At http://localhost:5173, a prefilled branding prompt and a **Run** button appear once dependencies are installed and the dev server is started:

```bash
npm install
npm run dev
```

Anyone who has not run `claude login` adds a step between those two: `cp .env.example .env`, then swapping the placeholder value in `.env` for an Anthropic API key. A short wait after clicking **Run** is expected because every preview is a full HTML fragment, with progress reported in the status line. These steps launch the Claude Agent SDK's TypeScript AskUserQuestion HTML previews demo.